**List versions, delete versions, nothing else**

Two S3 actions make up the whole policy of the role that erases media in an Enterprise Frontier Safeguards (EFS) bucket on Amazon S3: `s3:ListBucketVersions` and `s3:DeleteObjectVersion`. Downloading (`s3:GetObject`), uploading (`s3:PutObject`), `s3:DeleteObject` and use of the KMS key are not granted. The reach of both actions ends at `media/*` and `safeguards-data/media/*`. In the Terraform setup file, whose published copy is for review, the statements are `ListMediaVersions` and `HardDeleteMediaVersions`, and the policy is `anthropic-media-erasure`.